**Tracking what a cleanup step cost**

Kenji handles budgets for a platform team and wants a record of the time and tokens that each stage of a code migration used, in a form that he can load into a spreadsheet.

The post-parity burndown prompt in Anthropic's Claude Code Migration Kit, `prompts/06-post-parity.md`, has Claude append one timestamped line for the step to `migration/cost-log.tsv`. If the file is absent, Claude creates it with this header, where `\t` is a tab:

```
step\ttimestamp\twall_clock_min\ttokens\tsubagents\tmodel
```

Rows are plain tab-separated values with no `key=` prefixes. Real values go in where available, and `unknown` goes in where they are not. The prompt gives this example of a valid row:

```
3	2026-06-11T14:02Z	21	2035336	35	claude-sonnet-4-6
```

The step number and values vary from run to run, while the format stays the same.